**Why does a plugin's MCP server have a name locally but show "custom" in a cloud session?**

*On my laptop, Claude Code's cost metric gives `mcp_server.name` as `plugin_...` with tool `custom`. In a cloud session the same server is just `custom`. What decides this?*

From Claude Code v2.1.312, a remote MCP server is named verbatim on `claude_code.cost.usage` when it has a fixed URL and a plugin from Anthropic's official marketplace declares it. The format is `plugin_<plugin>_<server>`. In that situation `mcp_tool.name` can still read `"custom"`, which matches your laptop.

The server name turns into `"custom"` when the plugin's marketplace copy didn't come from Anthropic's registered source. A copy mounted from a seed directory in a cloud session is one such case, so check how the marketplace reaches your cloud environment.